**New to this. I sent exactly the same paragraph to Claude Haiku 4.5 and to Claude Haiku 5.5, and the newer model counted noticeably more tokens. Did I do something wrong?**

Nothing is wrong; the two models count differently. A tokenizer is the component that splits text into tokens, and Claude Haiku 5.5 uses the newer one that Claude 4.7 and later models also use. With it, identical input text comes to approximately 30 percent more tokens than on Claude Haiku 4.5.

Don't expect every test to land on that number. The exact increase depends on the content, so your paragraph may show more or less than 30 percent. Anything you measure or budget in tokens changes with the move, so recount your prompts and revisit `max_tokens` and cost estimates for Claude Haiku 5.5.